A team making a ticket-sales web app needs realistic response bodies to test its checkout screen before the backend is finished. Until now someone has typed sample JSON files by hand, and the files disagree about field names.

Claude can generate these bodies with structured outputs, which make its response follow a JSON schema sent with the request. In the Anthropic Python SDK, the team defines a Pydantic model with four fields, `status`, `data`, `errors` and `metadata`, and passes it to `client.messages.parse()` as `output_format=APIResponse`:

```python
from pydantic import BaseModel

client = Anthropic()


class Payload(BaseModel):
    message: str


class APIError(BaseModel):
    code: str
    detail: str


class Metadata(BaseModel):
    request_id: str


class APIResponse(BaseModel):
    status: str
    data: Payload
    errors: list[APIError] | None = None
    metadata: Metadata


response = client.messages.parse(
    model="claude-opus-5-6",
    max_tokens=1024,
    output_format=APIResponse,
    messages=[
        {
            "role": "user",
            "content": "Write an API response: request req_2abc3def has an invalid email.",
        }
    ],
)

print(response.parsed_output)
```